Accuracy fell by roughly 4 percentage points on Anthropic's internal browse-comprehension benchmark, with n = 1,266, when the advisor tool's built-in default was compared against a coding-oriented prompt. The advisor tool is the beta Claude API feature through which a faster model consults a higher-intelligence one. The text responsible for the drop was a close variant of the alternative system prompt Anthropic offers for Claude Haiku 4.5 executors on coding workloads.